A ferry operator wants Claude to read tide tables from a harbor authority's site. The developer's script adds a rule that opens that host, and the call comes back as a bad request.

The script is using the Claude Tag API, a beta for Claude Enterprise organizations only, to add a domain entry: a Bundle's rule that allows or blocks hosts. The response has status `400`, code `credential_host_restricted`, and this message:

```text
match.hosts: a network rule of the organization that this API cannot change blocks requests to a host
```

The organization already blocks the harbor host with an entry that the API can't change. Examples of such entries are a read-only entry and an entry in one of the Bundles that the API can't change. The developer can drop the host or change the block entry in claude.ai.